**Q: Which rules does the `/compliance` skill in Claude for Financial Advisors check against, and can it write material as well as review it?**

The `/compliance` skill in Anthropic's Claude for Financial Advisors plugin pre-checks client-facing material against four areas: the SEC Marketing Rule, antifraud, books-and-records and Reg BI (Regulation Best Interest). A review produces a findings table, suggested disclosures and a clean redraft. It can also write: when asked for a draft, it writes one to the checklist's standard and then reviews that draft the same way. The plugin's README describes the plugin as educational and operational support for advisors, not investment, legal or tax advice.